**Writing tests for a path validator behind Claude's text editor tool. Which attacks belong in the suite?**

Cover four kinds of escape, since the `path` in a Claude API text editor call (`text_editor_20250728`) is untrusted model output:

- `..` segments that climb out of the project root
- symlinks that lead outside it
- absolute paths outside the root
- URL-encoded traversal such as `%2e%2e%2f`

Each should end in a rejected request. Build the validator on your language's built-in path utilities. In Python, that is `pathlib.Path.resolve()` for the canonical form, then `.is_relative_to(root)` on the result. One more property deserves a test or a review rule: the raw `path` value never goes directly to `open()`, `writeFile` or `unlink`. File calls should only receive a path that passed the check.